**Q: What base image and packages do I need to compile a Zoom Meeting SDK Linux bot in Docker?**

The partner-built Zoom plugin in anthropics/knowledge-work-plugins uses a multi-stage build on `ubuntu:22.04`. Its first stage, named `builder`, installs the dependencies, unpacks the SDK and compiles the bot:

```dockerfile
FROM ubuntu:22.04 AS builder

RUN apt-get update && apt-get install -y \
    build-essential cmake \
    libx11-xcb1 libxcb-xfixes0 libxcb-shape0 \
    libglib2.0-dev libcurl4-openssl-dev

COPY zoom-meeting-sdk-linux_*.tar.gz /tmp/
RUN cd /tmp && tar xzf zoom-meeting-sdk-linux_*.tar.gz

COPY . /app
WORKDIR /app
RUN cmake -B build && cd build && make
```

Because the archive name is the wildcard `zoom-meeting-sdk-linux_*.tar.gz`, the stage unpacks any SDK version without naming it. A separate runtime stage then takes the built output from this one.